**Q: The skill in the Board Game Design plugin only applies if I already have a board game concept, right?**

No, it covers more than that. The Board Game Design plugin in the Claude marketplace includes a skill named `board-game-design`, and the skill's description says to use it "when someone wants to make, create or design a game to play together." The description names three kinds of game: a board game, a card game or a party game. The game can be for family, friends, a couple or a club, or it can be a present. The description also says to use the skill when someone asks for a game idea, so you can arrive without a concept and ask for one.